**Q: Which vendor or setup does Anthropic make API developers use for their child safety program?**

None in particular. Anthropic does not require developers to use any specific vendor or program, and it holds that no single architecture for a child safety program is the correct one. What is viable depends on your platform, its size, the surfaces where users can engage, submit or generate content, and your jurisdiction. Many platforms have already built prevention and response capabilities suited to their own contexts, and newer programs can draw on the shared guidance, tooling and reporting infrastructure that the field has developed. You remain responsible for implementing appropriate safeguards on your deployment.